The `enabled` value of the `state` parameter, sent to the Claude API's Update Compliance Settings endpoint (`POST /v1/organizations/compliance_settings`, in the beta part of the API reference), has two effects. It turns on the Compliance API for the organization, and it begins capturing organization activity events. The request body in object form looks like this:

```json
{
  "state": {
    "type": "enabled"
  }
}
```